Cookie import in Claude Desktop's built-in browser brings in cookies for certain sites from another browser. Claude Desktop v4.16336.0 (2026-11-03) removed claude.ai from the sites that it can import cookies for. The change also reached people who had imported claude.ai earlier: they were signed out of claude.ai in the built-in browser the next time the app launched.